**Q: I deleted my SSH session in the Claude Desktop app (we're on third-party), so the transcript is gone from the server as well, correct?**

No, it's still there. In Claude Desktop on third-party (3P), deleting an SSH remote session in the app leaves its transcript on the remote host. You'll find it in `~/.claude/projects/` in the SSH user's home directory on that host, and files attached to the session are in `~/.claude/uploads/` there. To get rid of the transcript, delete it on the remote host yourself. Claude Desktop also copies SSH transcripts to the device, into folders in `~/.claude/projects/` whose names start with `ssh-`, so check that location as well.